The treasurer-turned-webmaster of a small nonprofit is scheduling a recurring review of its site's code and needs starting numbers for how long each run may go and how much it may spend.

The Claude Cookbook scheduled repository reviewer, a Claude Agent SDK recipe in Python pinned to `claude-sonnet-5`, uses two sets of caps. The first run is a full baseline review. Later runs resume the previous session with earlier findings already loaded, and they get tighter limits:

```python
FIRST_RUN_BUDGET_USD = 0.25
FOLLOW_UP_BUDGET_USD = 0.20
FIRST_RUN_MAX_TURNS = 20
FOLLOW_UP_MAX_TURNS = 14
```

The baseline gets 20 turns and $0.25, and follow-ups get 14 turns and $0.20. These feed `max_turns` and `max_budget_usd` in `ClaudeAgentOptions`, with the budget picked by whether a session id is being resumed. A run stops only after spend has exceeded its budget, so it can end over the cap.